**Q: I learn best from a working project. Is there an example app I can look at for shared experiences in Zoom meetings?**

The Collaborative Apps guide in the Zoom plugin, a partner-built plugin in Anthropic's knowledge-work-plugins GitHub repository, points to a sample app at https://github.com/zoom/zoomapps-texteditor-vuejs. The guide is about Zoom Apps where multiple meeting participants interact with the same shared state at once, and the sample appears in its list of detailed guides. The same list includes a Collaborate Mode Example described as a complete implementation, an App Communication guide on instance messaging, and a Breakout Rooms guide on cross-room state sync.